**Output and thinking levers ruled out**

A no-commentary prompt, per-turn effort, Sonnet 5.5's `between_tools` and thinking off were all rejected for the example agent in the Claude Cookbook's Claude API latency guide (November 2, 2026). No commentary had little to remove, as the agent wrote almost nothing between tool calls. Per-turn effort, which tunes effort for individual turns, didn't fit because each task was one job at one difficulty. `between_tools` skips the up-front think, but the agent's replies opened with a lookup, so there was none to skip. Thinking off failed the accuracy bar at every effort level.